Priyanka, a backend engineer, never kept much on claude.ai, but her laptop holds weeks of tasks and Code sessions from an earlier Claude Desktop install. Her company now runs Claude Desktop on third-party (3P). She opens the **Import from Claude** wizard from **Settings > Import & export**, and the first screen asks her to sign in to claude.ai or pick an export file, neither of which she needs.

She can move past it. Step 1, **Chats**, covers claude.ai chats and projects, and anyone who wants only local sessions clicks **Skip this step** there instead of **Continue**. The wizard goes on to step 2, **Claude & Code**, which finds the sessions on her machine. Importing earlier sessions from the computer is turned off if her administrator has set `allowedOrganizationUuids` under `claudeAiImport`.